Each time a film production company starts a new shoot, its developer clones the scheduling agent so that crews don't mix up their notes. The clones also carry separate, drifting copies of the company's call-sheet conventions.

Multiple memory stores solve this in Claude Managed Agents. A memory store (beta) is a collection of text documents that persists across sessions, and one session can attach up to 8 at creation. Three common reasons for using several all apply here:

- **Shared reference material:** one read-only store of standards, conventions or domain knowledge is attached to many sessions and kept apart from each session's own read-write store.
- **Product structure:** one store per end user, team or project, with a single agent configuration shared by all, replaces the clones.
- **Different lifecycles:** a store can outlive any single session or be archived on its own schedule, such as when a shoot wraps.